Condition is a FHIR R4 resource whose only required field is `subject`, according to the resource examples reference of the `fhir-developer` skill in Anthropic's Claude for Healthcare plugin. The reference adds a note that `code` and `clinicalStatus` are optional, even though its sample Condition includes both. In that sample the required `subject` element is a reference to a Patient:

```json
"subject": {"reference": "Patient/123"}
```